Transient `session.status_idle` events are idle events that Claude Managed Agents emits before the session's work is finished. Examples include the gap between parallel tool executions, the wait for a `user.tool_confirmation` (the client's allow or deny decision on a tool call), and the wait for a `user.custom_tool_result`. A client that breaks on the event type alone exits too early in these cases. It must inspect the event's `stop_reason`, where the type `requires_action` shows that the agent is waiting on the client.